**Q: My header-only logging found 40 stale thinking blocks, then the `drop_block` replay of the same chats removed more. Which number is wrong?**

Neither. When a Claude API request carries the preserved-thinking header with the `drop_block`/`error` field unset, mismatched thinking (blocks whose earlier conversation was edited) can be reported as `thinking_mismatch_allowed` entries rather than removed. Those entries are a lower bound on what `drop_block` would strip, so a replay that removes more blocks is consistent with your log. The record-only pass is still worth doing first because it locates edits without changing the model's input; take the actual loss from the replay. It does not work where enforcement is the default, such as Claude Fable 5.2 or Claude Mythos 5.2, since header-only mismatches return a 400 there.